# Questions and answers: updates in Claude Code

**Can Claude Code upgrade itself when I installed it with a package manager?**

It can on Homebrew and WinGet installations. Set the environment variable `CLAUDE_CODE_PACKAGE_MANAGER_AUTO_UPDATE` to `1`, and Claude Code runs the package manager's upgrade command in the background when a newer version exists. With any other package manager, it displays the upgrade command and leaves it unrun.

**After upgrading, fast mode no longer uses Claude Opus 4.6, although `CLAUDE_CODE_OPUS_4_6_FAST_MODE_OVERRIDE` is still set. Why?**

That variable once pinned fast mode to Opus 4.6 instead of the current default. Claude Code v2.1.160 removed it, and setting it now has no effect. Opus 4.6 does not support fast mode anymore, so you can delete the line.

**What about plugin marketplace updates on a machine with no network access?**

A marketplace refresh fails when it can't reach the remote or can't authenticate. In an offline or airgapped environment, re-cloning would run into the same failure. `CLAUDE_CODE_PLUGIN_KEEP_MARKETPLACE_ON_FAILURE=1` tells Claude Code not to attempt the re-clone and to stay on the existing marketplace checkout.

**Where do I set these?**

Export them in the shell for one terminal session, or put them under `env` in a settings file so they apply at every launch. This file suits a Homebrew laptop that is often offline:

```json
{
  "env": {
    "CLAUDE_CODE_PACKAGE_MANAGER_AUTO_UPDATE": "1",
    "CLAUDE_CODE_PLUGIN_KEEP_MARKETPLACE_ON_FAILURE": "1"
  }
}
```

Deleting a variable from the file doesn't unset it in a running session; the removal applies the next time you launch `claude`.